Two callers can update the same Claude Managed Agents agent at nearly the same moment, so each has to decide whether its write depends on the state it last read. A caller that wants that guard, known as optimistic concurrency, states which version it expects. A caller that wants its write applied regardless states nothing. Both are valid, because the field that carries the expectation, `version` on `POST /v1/agents/{id}`, is optional.

```json
{"version": 6, "system": "Answer in short paragraphs."}
```

This body applies only while the agent is at version 6.